# Design note: telemetry configuration for a service with several Claude Agent SDK agents

**Context.** One service runs several agents with the Claude Agent SDK and should report to an existing OpenTelemetry collector.

**Export versus in-process reading.** The SDK response stream already exposes token usage and cost, which would suffice if the service only had to read those numbers itself. The goal here is data in an observability backend, so the service uses OpenTelemetry export. Components that use the Claude API or Managed Agents are out of scope; the guide "OpenTelemetry for the Claude API" covers them.

**Signals.** The service enables two signals, and neither requires `CLAUDE_CODE_ENHANCED_TELEMETRY_BETA`:

* Metrics, through `OTEL_METRICS_EXPORTER`, count tokens, cost, sessions, lines of code and tool decisions.
* Log events, through `OTEL_LOGS_EXPORTER`, give one structured record per prompt, API request, API error and tool result.

**Naming.** Dashboards take metric names, event names and attributes from the Claude Code Monitoring reference. The Agent SDK runs the Claude Code CLI and so emits the same data.

**Default location.** Variables go in the process environment before startup, the recommended approach for production. The CLI child process inherits them by default, so `query()` calls need no change and `options.env` is omitted.

```bash
export CLAUDE_CODE_ENABLE_TELEMETRY=1
export OTEL_METRICS_EXPORTER=otlp
export OTEL_LOGS_EXPORTER=otlp
export OTEL_EXPORTER_OTLP_PROTOCOL=http/protobuf
export OTEL_EXPORTER_OTLP_ENDPOINT=https://collector.example.com:4318
export OTEL_EXPORTER_OTLP_HEADERS="Authorization=Bearer your-token"
```

A Dockerfile, Kubernetes manifest or orchestrator can carry the same values.

**Exceptions.** An agent whose telemetry settings differ from those of other agents in the same process sets them per call, in `ClaudeAgentOptions.env` for Python or `options.env` for TypeScript. Python merges the values over the inherited environment. TypeScript replaces it entirely, so such calls must include `...process.env` to retain `PATH`, `ANTHROPIC_API_KEY` and the other variables.